Anthropic's "The enterprise AI transformation guide for retail" has aims beyond choosing use cases. It sets out to show how to structure pilots so that they demonstrate value quickly while building organizational capability. It also intends for readers to understand what it calls "proven approaches" in three areas: managing change, AI upskilling, and driving adoption across diverse teams.